**`summarize_long_document`: the per-chunk step**

`summarize_long_document(text, max_tokens=8192)` is a Python function in the Claude Cookbook guide "Summarization with Claude" (August 7, 2024). It splits the text into chunks and summarizes each one with `guided_sublease_summary`, the guide's function for structured sublease summaries, running on `claude-haiku-5-5`. Any other summarization function, such as `basic_summarize`, can take its place.

```python
def chunk_text(text, chunk_size=2000):
    return [text[i : i + chunk_size] for i in range(0, len(text), chunk_size)]

def summarize_long_document(text, max_tokens=8192):
    chunks = chunk_text(text)
    chunk_summaries = [
        guided_sublease_summary(chunk, model="claude-haiku-5-5", max_tokens=max_tokens)
        for chunk in chunks
    ]
```